**Planning a Claude Managed Agents app with a dozen subagents. Will I need an open stream for every one of them just to catch approval requests?**

A single connection covers it. In a multiagent session (Managed Agents is in beta, header `managed-agents-2026-04-01`), each agent works in its own session thread. When a subagent needs something from your client, such as permission to run a tool call or the result of a custom tool, the server cross-posts the event to the primary thread. The primary thread is the session-level event stream at `/v1/sessions/{session_id}/events/stream`. The cross-posted event includes `session_thread_id`, which identifies the session thread where the request originated. Open an individual thread's stream when you want to investigate that agent's reasoning and tool calls in detail.